**Q: What's bundled in the Parallel plugin for Claude?**

The Claude marketplace listing for Parallel shows six skills under "What's included":

- `migrate-to-parallel` moves Exa, Tavily, Perplexity or Firecrawl integrations to Parallel products.
- `parallel-api` is for building apps and agents on the Parallel API.
- `parallel-cli-setup` installs or upgrades the Parallel CLI, authenticates, and checks the account balance.
- `parallel-data-enrichment` adds web-sourced fields to lists in bulk.
- `parallel-decide` gives CLI-backed decisions grounded in current web evidence.
- `parallel-deep-research` is for explicitly requested deep research only, since it is slower and more expensive than `parallel-web-search`.

The listing also includes `parallel-subagent`, which runs `parallel-cli` commands and returns output but cannot read files.